Results from the Claude Message Batches API stay available for 29 days after the batch is created. A batch is a group of Messages API requests processed asynchronously, and its results are fetched in a separate step. The 29-day window is counted from creation, not from the moment that processing finishes.